Mapping how a hospital supplier handles orders is this month's project for a business analyst. She records the company's processes in Duvo, and she has many to enter, tag and relate to one another. She would like to do that from Claude.

Duvo's processes of this kind are called Clarity processes, and the Duvo plugin for Claude can pull them up from a connected Duvo workspace. Its tool list also includes five Clarity tools that create or assign:

- `createClarityProcess` for a new process
- `createClarityProcessLabel` for a new label
- `assignClarityProcessLabels` for putting labels on processes
- `createClarityProcessLink` for a process link
- `createClarityLandscapeNode` for a landscape node

Creating a label and assigning labels are separate tools, so her tagging work involves two different names. She finds the plugin in the Claude marketplace at claude.com/marketplace/plugins/duvo-mcp.